**What begins rolling out in Fall 2026**

Fall 2026 marks the start of a phased rollout for organizations whose privacy or regulatory obligations make it difficult for Anthropic to hold their retained data. The offering released in those phases is Anthropic's Enterprise Frontier Safeguards, known as EFS. It provides automated safety monitoring together with the choice to keep retained monitoring data in customer-controlled cloud infrastructure. Fall 2026 is when the phases begin, so EFS arrives in stages rather than in a single release.